**Savri connector: which tools cover sites and traffic?**

Five of the 15 tools in the Savri Claude Connector deal with sites and traffic data:

- `savri_list_sites`
- `savri_get_stats`
- `savri_get_pages`
- `savri_get_referrers`
- `savri_get_countries`

Savri is a web analytics platform, and its listing in the Claude marketplace says that the connector reads traffic data such as visitors, pageviews, top pages, referrers and countries. The remaining ten tools handle properties, conversion goals and funnels. According to the listing, Claude reaches only the sites that you already have access to in Savri.